Each August a school-uniform shop is buried in messages about sizing, embroidery and exchanges. Claude now assigns them to teams through the Claude API, and the embroidery desk keeps a paper tally of tickets that it hands back. The developer wants to turn that tally into something comparable with other support operations.

Two complementary ticket routing metrics describe first-time correctness. The tally is raw material for the rerouting rate, which shows how often tickets need reassignment after initial routing. Aim for less than 10 percent; top-performing systems get to 5 percent or less. Its companion is routing accuracy, typically calculated as correctly routed tickets out of total tickets, where "correct" means the right team or person on the first try. Industry benchmarks often aim for 90–95 percent, although the figure can vary with how complex the support structure is.